Making an uploaded file available at `/data.csv` in a new Claude Managed Agents session takes three existing IDs: the agent's, the environment's and the file's. With PHP SDK 1.0.0 or later, the beta session creation call accepts a `resources` list, and one entry pairs the file ID with its mount path. That entry is built by `BetaManagedAgentsFileResourceParams::with()`, imported from the `Anthropic\Beta\Sessions` namespace.

```php
use Anthropic\Beta\Sessions\BetaManagedAgentsFileResourceParams;

$mount = BetaManagedAgentsFileResourceParams::with(fileID: $file->id, mountPath: '/data.csv');

$session = $client->beta->sessions->create(
    agent: $agent->id,
    environmentID: $environment->id,
    asyncTools: ['type' => 'enabled'],
    resources: [$mount],
);
```